Ability to service debt is measured by dividing EBITDA by Interest Expense, a ratio called Interest Coverage. Leverage is expressed in two ways, both over last-twelve-months (LTM) EBITDA: Total Debt / LTM EBITDA gives the leverage multiple, and (Total Debt - Cash) / LTM EBITDA gives Net Debt / EBITDA, which is leverage net of cash. These are the formulas Claude displays on the Balance Sheet tab, if credit analysis is requested by the user or required by the template, under Anthropic's 3-statement-model skill in anthropics/financial-services.